**The five breakout room roles in the Zoom Windows Meeting SDK**

Breakout room roles are how the Zoom Windows Meeting SDK controls breakout room functionality, as described in the partner-built Zoom plugin's guide in Anthropic's knowledge-work-plugins repository. There are five distinct roles, and each one has an interface of its own:

| Role | Interface |
|---|---|
| Data | `IBOData` |
| Admin | `IBOAdmin` |
| Creator | `IBOCreator` |
| Assistant | `IBOAssistant` |
| Attendee | `IBOAttendee` |

The roles are not exclusive, since one user can have several of them simultaneously.